**The gateway in our `ANTHROPIC_BASE_URL` doesn't serve a model list, and we can't change it. Are we stuck on old models with self-hosted Claude Managed Agents?**

No. Add a model entry for the newer model to the server's settings. On the `anthropic` and `bedrock` providers, the server normally finds a model newer than its release in the provider's model list, and saving an agent fails with `model is not supported` when it can't read that list. A model entry lets the server use the model without the list, which clears that cause of the error.

Set `effort_default` in the entry, because otherwise the model can inherit an earlier model's default effort level. Restart your servers once the entry is in place.